In the data model for a poetry feedback site, every "restriction started" row waits for a matching "restriction ended" row. The author assumes that each ending produces a notification from Anthropic.

On the Claude API, an enforcement action (a restriction or ban on a user profile) can end in three ways, and only two are triggers for the organization webhook event `user_profile.enforcement_action_resolved`:

| How the action ends | Triggers the event? |
| --- | --- |
| Anthropic resolves it | Yes |
| Its `expires_at` time passes | Yes |
| The profile is deleted | No |

A poet whose profile is deleted would leave a row open forever, so the site's deletion code should close those rows itself. Retrieving a deleted profile returns a `404`. Organization webhooks are in beta (header `webhooks-2026-10-07`), and delivery of user profile events isn't live, so Anthropic doesn't send this event for any of the three cases.